# Decision guide: which Claude Console setting changes what goes to your EFS bucket?

A workspace on Enterprise Frontier Safeguards (EFS, in beta) can use a customer-owned Amazon S3 bucket under two settings. **Sealed Safety Data storage** covers Sealed Safety Data, and **Safety Case and Transcript storage** covers Transcripts and Safety Cases. The right change depends on your goal.

**You want the same data in a different S3 bucket.** After you create and connect the new bucket, visit every workspace on the old one. Select the new bucket under **Sealed Safety Data storage**, do the same under **Safety Case and Transcript storage** wherever that setting uses the old bucket, and save.

**You want Transcripts and Safety Cases to stop arriving, and nothing else.** Set **Safety Case and Transcript storage** to **Not copied to your storage**. If Sealed Safety Data still flows to the bucket, stop there. Don't delete the storage destination, and don't remove Anthropic's access.

**You want to stop using the bucket altogether.** On each workspace's Data retention page, choose a card other than **Enterprise Frontier Safeguards** and save. Two effects come with this choice. A workspace that stops sending Sealed Safety Data to your bucket leaves EFS, and the **Anthropic managed** card re-enables Anthropic Human Review by default. The sequence also matters: detach the workspaces, keep the bucket while it drains, and take away Anthropic's access as the final step.

| Goal | Where | What to select |
| --- | --- | --- |
| New S3 bucket | Each storage setting that uses the old bucket | The new bucket |
| End Transcript and Safety Case copies | **Safety Case and Transcript storage** | **Not copied to your storage** |
| Stop using the bucket | Data retention cards | Any card but **Enterprise Frontier Safeguards** |